**Q: I've deployed plenty of desktop software across a fleet. What does Anthropic give IT for rolling out Claude Desktop when it runs through AWS, Google Cloud, or Microsoft Foundry?**

Anthropic's June 22, 2026 announcement of the beta names three deployment tools. The first is per-user SSO (single sign-on). The second is a set of MDM policy templates, for use with mobile device management tooling. The third is an offline installer. IT teams can use these to roll out the Claude Desktop app, which on AWS, Google Cloud, and Microsoft Foundry brings chat, Claude Cowork, and Claude Code together in one application. The release is in beta.